**Q: Claude Code won't accept `--dangerously-skip-permissions` in my dev container. The shell in there runs as root. Related?**

Yes. The Claude Code CLI rejects `--dangerously-skip-permissions` whenever it is launched as root. A dev container intended for unattended runs needs its `remoteUser` setting to name a non-root account, such as `node`. Check that value in your dev container configuration and switch it away from root.

Once the flag is accepted, you no longer get to review tool calls before they run. Claude can edit any file in the bind-mounted workspace, which shows up directly on your host, and can reach anything the container's network policy permits. Use the flag only with trusted repositories, and restrict the container's outbound traffic.